Nothing in the logs looks wrong, yet a chess-coaching app's developer is uneasy. The app analyzes a game with Claude Fable 5.2, then moves the conversation to a different model for follow-up chat, sending along the thinking blocks (the content blocks that carry the model's reasoning). Every request succeeds, so she assumes that the analysis carries over.

It does not. As of the November 9, 2026 launch, no other model read the thinking blocks of Claude Fable 5.2 or Claude Mythos 5.2, so the Claude API dropped those blocks on a model switch and returned no error. This was a breaking change from Claude Fable 5.1, and a successful response is no proof that the blocks were used.

Accounts imposed a second limit: thinking blocks from both models worked only in the account that produced them or in an account linked to it.